**An error after shortening a Claude fallback list**

Trimming the list of fallback models and then reusing existing state with it can produce an error. The state tracks the entry that took over by where it sits in the list, which ties the saved value to the list that it came from. That value is the index of `BetaFallbackState`, the state object of the beta client-side refusal fallback middleware in the Claude SDKs.